# Decision guide: is `cloudflare-containers/` the right self-hosted sandbox?

The anthropics/claude-quickstarts repository has several demos for running managed-agent sessions on your own infrastructure. They differ in whether the agent can read the environment key, the credential used to claim work from a self-hosted environment's queue.

**Does every session in the environment trust every other?** If not, skip `cloudflare-containers/`. Its containers run `ant beta:worker run`, which has no per-session credential, so the Cloudflare Worker hands the environment key to each container. The agent runs arbitrary bash and can therefore read the key, and that key can claim any session's work in the environment. The containers protect Cloudflare's hosts. They do not protect sessions from one another.

**Which variants avoid the exposure?**

| Demo | What happens with credentials |
|---|---|
| `cloudflare-containers/` | Environment key passed into every container, readable by the agent |
| `cloudflare-worker/` | Key kept out of anything the agent can read |
| `modal/`, `daytona/`, `vercel/`, `docker-memory/` | Each sandbox gets a per-session token instead |

**Are you ready to opt in explicitly?** The Containers variant does nothing by accident. Its Worker force-stops and refuses all work items until `wrangler.toml` contains:

```toml
ALLOW_ENVIRONMENT_KEY_IN_SANDBOX = "true"
```

The sibling providers use the same switch for their fallback. After you turn it on, the Worker logs a warning every time it starts a container.

**Who can create sessions in your workspace?** Anyone able to create a session there with this `environment_id` gets a container on your Cloudflare bill. The demo's README states the rule directly: "The environment is the unit of trust."